How a recipe card will be used decides which format to ask Claude for. A copy meant for the printer, or one to download and keep, calls for a PDF. A version that relatives will open from a link calls for an HTML artifact, with the condition that the Claude plan determines if sharing is available and how it works. Because Claude can render one piece of content in several formats, a user can request both.